"Which credential do I ask for?" is the first question from a contractor hired by a travel agency to build a small status page that lists recent Claude events in the company. She is unsure whether only an administrator's key will do.

The data comes from the Compliance API Activity Feed, and two kinds of key are able to call it. A Compliance Access Key, which begins with `sk-ant-api01-...`, works when it carries the `read:compliance_activities` scope. An Admin API key, which begins with `sk-ant-admin01-...`, can call the feed as well. The scope is the requirement in both cases: `read:compliance_activities` has to be present on the key that is sent. Her request to the agency should therefore name that scope, and either key type then goes in the `x-api-key` header.